Holding a browser open for a whole upstream transcription response is something hosted UIs should avoid with Zoom Scribe; an async request/polling flow around the synchronous fast mode is advised in its place. When uploads are large or the media is long, a synchronous wait through the web UI is brittle and batch mode is the advised choice, leaving fast mode for smaller, interactive files. These guardrails appear under the `504 Gateway time-out` entry of "Common Drift and Breaks", the Scribe troubleshooting guide in the partner-built Zoom plugin of anthropics/knowledge-work-plugins.